An automation specialist wants Claude to help with STAAD.Pro work, but he expects to spend hours pasting reference material into the chat before the assistant understands how to program against the software. He asks whether there is a shorter route.

According to Bentley Systems, the OpenSTAAD MCP Server supplies that material itself. The server is Bentley's plugin in the Claude marketplace for connecting Claude to STAAD.Pro. Its listing calls it "AI-friendly" and says it provides documentation, guidance and feedback via dedicated tools. The stated purpose is to help an AI agent ramp up quickly on the STAAD.Pro API, the programming interface to the software.

If Bentley's description holds for his work, the agent gets its orientation through the server's own tools. He adds the plugin to Claude and keeps STAAD.Pro running locally, which the server requires.